# Development and Production in a Zoom Team Chat App

A Zoom app has two environments, Development and Production, and several of its settings come in a version for each. The distinction recurs throughout the Environment Setup guide of the team-chat skill in the Zoom plugin, which lives at `partner-built/zoom-plugin` in Anthropic's knowledge-work-plugins GitHub repository. That guide covers three tasks: configuring a Zoom Team Chat development environment, obtaining credentials and setting up the app.

The first pair of versions concerns the app credentials. Zoom's build flow generates a Client ID and a Client Secret automatically, and it does so for both environments. The guide notes that the development credentials and the production credentials are different.

The second concerns the OAuth Redirect URL, the required field that names the app's OAuth callback endpoint. The guide's example for local development is `http://YOUR_DEV_HOST:4000/auth/callback`, and its example for production is `https://yourdomain.com/auth/callback`. A companion setting, the OAuth Allow Lists, is also required and holds all the URLs that Zoom should allow as valid OAuth redirects. An entry can be a complete URL such as `https://subdomain.domain.tld/path/oauth/callback` or a base URL such as `https://subdomain.domain.tld`.

The third applies only to apps that use the Chatbot API. Once Chatbot has been enabled in the Features tab, and not before, Bot Credentials shows two bot identifiers in the format `v1abc123xyz@xmpp.zoom.us`. Bot JID (Development) is meant for testing, while Bot JID (Production) is meant for live apps.